**Active and normal video elements compared**

The Windows Custom UI example in the Zoom plugin (knowledge-work-plugins repository) uses two kinds of video element from the Zoom Meeting SDK. Both come from `CreateVideoElement` on the video container and both are cast with `dynamic_cast` to a more specific interface. They differ in how they decide whose video to show.

| | Active element | Normal element |
|---|---|---|
| Type argument | `VideoRenderElement_ACTIVE` | `VideoRenderElement_NORMAL` |
| Cast to | `IActiveVideoRenderElement*` | `INormalVideoRenderElement*` |
| Shows | The current speaker, followed automatically | One specific participant |
| Calls in the example | `SetPos`, `Show()`, `Start()` | `Subscribe(userId)`, `SetResolution(VideoRenderResolution_360p)`, `Show()`, `SetPos(r)` |
| Place in the window | Top 70%, or the whole window with no gallery | An equal-width slot in the bottom 30% |

For the active element, `Start()` is the call that begins auto-tracking the speaker:

```cpp
err = pVideoContainer->CreateVideoElement(&pElement, VideoRenderElement_ACTIVE);
IActiveVideoRenderElement* pActive = dynamic_cast<IActiveVideoRenderElement*>(pElement);
pActive->SetPos(activeRect);
pActive->Show();
pActive->Start();
```

A normal element instead needs a user ID to subscribe to. The app gets IDs by calling `pMeetingService->GetMeetingParticipantsController()` and then `GetParticipantsList()` on the result. That returns an `IList<unsigned int>*`, which is read with `GetCount()` and `GetItem(i)`. The example walks this list, stopping at a `MAX_GALLERY` cap, and makes one normal element per user for the gallery strip.

In the layout, each gallery slot's width is the total window width divided by the number of gallery elements. If the gallery is empty, the active speaker element is given the full window.